# Design note: skill aliases under deny rules and `skillOverrides`

Some bundled Claude Code skills answer to an alias, a second name: `checkup` for `/doctor` and `review` for `/code-review`. Two mechanisms restrict skills, permission deny rules and the `skillOverrides` visibility setting, and they treat aliases differently.

**Deny rules follow the alias.** Denying `Skill(review)` blocks the bundled `/code-review`. A similar widening covers nested skills: `Skill(deploy)` blocks one listed as `apps/web:deploy`, which Claude Code didn't do before v2.1.260 when the rule held only the unqualified name. For a block that holds under every name, the parameter form `Skill(skill:deploy)` stops the skill no matter what Claude calls it, including by alias or display name.

**`skillOverrides` follows the alias only in certain places.** In managed settings, or in a file passed with the `--settings` flag, an entry under an alias applies to the skill behind it:

```json
{
  "skillOverrides": {
    "checkup": "off"
  }
}
```

From either of those locations, this entry applies to `/doctor`. Three limits hold:

- An alias entry can tighten a skill's visibility and can never loosen it.
- An entry under the skill's own name in managed settings takes precedence over the alias entry.
- Before v2.1.260, Claude Code applied alias entries to the underlying skill from no settings location at all.

User, project and local settings match `skillOverrides` keys against skill names alone. A `review` key in any of them targets a skill actually named `review` and leaves `/code-review` untouched, so restricting the bundled skill there takes its own name.